**I saw a Code w/ Claude Tokyo session titled "How to integrate Claude into your daily life" and pictured tips for errands and hobbies. What was it actually supposed to cover?**

The description pointed toward product work. Yuta Hayashi's session at Code w/ Claude 2026 Tokyo was described as a talk on how far the product development process can be automated with Claude. The description, written in Japanese, named a second theme as well: practical insights for getting past the anxiety caused by the flood of information in the AI era, and for applying that information to the product in front of you. Hayashi, of Determinant, Inc., presented the session in Japanese on the Builder stage.